**A note to a new teammate on our web tool setup**

You asked why our Claude API integration has no search client and no page downloader, even though Claude answers questions from the live web. Both jobs belong to server-side tools, which run on Anthropic's infrastructure instead of in our process. Our whole contribution is two entries in the request:

```json
{
  "tools": [
    { "type": "web_search_20260318", "name": "web_search" },
    { "type": "web_fetch_20260318", "name": "web_fetch" }
  ]
}
```

Once those are declared, the queries, the fetching and the processing of results are handled by Claude automatically.

The two entries do different work. `web_search` is the tool for searching the web, and `web_fetch` is the tool for retrieving the content of a page. Our users need both, so one request lists them together.

You may look for a beta header or a `code_execution` entry that switches on dynamic filtering, the feature in which Claude runs code to filter search results before they reach the context window. There is none, and none is needed. Web search and web fetch versions dated `_20260209` or later have it built in, and on Claude 4.6 and later models, Fable and Mythos included, it activates automatically.

One setting calls for restraint. From `web_fetch_20260309` onward, web fetch accepts `use_cache: false`, which bypasses the fetch cache. Please reserve it for two situations: the user has asked for fresh content, or the page changes quickly. For every other fetch, leave the cache in use.